**Minimal Python from a clean virtualenv to Voyage AI vectors?**

Three steps: install, create a client, call `embed()`.

```bash
pip install -U voyageai
```

```python
import voyageai

vo = voyageai.Client()

texts = ["Reset your password from the login page.", "Invoices are sent monthly."]
result = vo.embed(texts, model="voyage-4", input_type="document")
print(result.embeddings[0])
```

The first argument to `embed()` is a list of strings, `model` names the embedding model, and `input_type="document"` marks the strings as texts to be searched. The function accepts a few other arguments too, and MongoDB's "Accessing Voyage AI models" page has more on the package. As written, the client reads your key from the `VOYAGE_API_KEY` environment variable. A model API key from MongoDB Atlas requires `voyageai` 0.3.7 or later.